**Q: How can I tell whether a user actually got a token for an MCP server through auto-connect?**

Look at the `outcome` field. In Anthropic's Compliance API activity feed, each `mcp_server_managed_auth_token_exchanged` activity reports a user's attempt to obtain an access token for an MCP server through enterprise managed authorization, also called auto-connect. You can filter the feed to that type:

```
GET /v1/compliance/activities?activity_types[]=mcp_server_managed_auth_token_exchanged
```

`outcome` is "success" when the token exchange succeeded and "failure" when it was rejected. The field is optional and can be null. To see which server was involved, read `mcp_server_name`, which holds the server's display name at the time of the exchange. That name is included only when available, while `mcp_server_id` is always part of the activity.